Years ago, Imani printed out Anthropic's consumer agreement and covered it in sticky notes to keep track of which paragraph said what. When she compared her old printout with a later version, the order and wording no longer matched her notes, and she wondered whether she had the wrong document.

The mismatch may come from a deliberate rewrite. In the update that took effect on April 15, 2024, Anthropic reorganized and simplified its Consumer Terms of Service to make them easier to understand. Anthropic said it did this with some help from Claude.

If Imani's printout dates from before April 15, 2024, its structure predates that reorganization. She should read the updated Consumer Terms of Service in full and move her notes onto that text, since the same update also changed the definition of "Providers" and clarified terms on software updates and open source software.